`get_text(response).split("<summary>", 1)[-1].strip()` is the Python expression that extracts a summary in the Claude Cookbook guide "Summarization with Claude". It applies when Claude's reply is wrapped in `<summary>` tags and `</summary>` is the stop sequence, which has already trimmed the closing tag. The `get_text` helper joins the response's text blocks, the split drops everything up to and including the opening tag, and `strip()` removes surrounding whitespace.

```python
def get_text(response):
    text_blocks = [block.text for block in response.content if block.type == "text"]
    if not text_blocks:
        raise ValueError(
            f"No text block in response (stop_reason={response.stop_reason}); "
            "if stop_reason is 'max_tokens', raise max_tokens."
        )
    return "".join(text_blocks)

summary = get_text(response).split("<summary>", 1)[-1].strip()
```